**Q: Where in a Claude Managed Agents config does the `auto` permission policy go, and who decides what happens to each call?**

It goes in the `default_config` of the prebuilt toolset, `agent_toolset_20260401`:

```yaml
type: agent_toolset_20260401
default_config: {permission_policy: {type: auto}}
configs: [{name: web_fetch, enabled: false}, {name: web_search, enabled: false}]
```

The server makes the decision, and each tool call ends up with one of three results. A call that the server judges safe runs. A high-risk call is denied. A call that the server cannot judge is paused.

Under `auto`, a call judged safe runs without a person seeing it first. For any tool that someone must review before it executes, set `always_ask` on that tool instead.